**Cleanup question: the workspace now points at our new S3 bucket, so can I remove the old bucket and Anthropic's roles tonight?**

Leave both in place for now. Under Enterprise Frontier Safeguards (EFS, in beta), moving a workspace to a different customer-owned bucket, or off EFS altogether, doesn't take effect right away. After a move between two Amazon S3 buckets made in one save or one request, new Sealed Safety Data can still go to the old bucket for a while. Keep the old bucket, and Anthropic's access to it, as the "Change or stop using your bucket" instructions describe.

A move made that way doesn't by itself send new data to Anthropic-managed storage. Detaching the old bucket before attaching the new one is different, because new Sealed Safety Data can then go to Anthropic-managed storage.